A developer at a property-management firm maintains an MCP tunnel in Claude Enterprise for a maintenance-ticket server. To switch certificate setups, he intends to rerun the installation in the same folder under the same `mcp-tunnel` name, since his shell history already holds those commands.

Reusing the folder risks overwriting the files of the install that is still serving requests. Changing a tunnel's certificate option involves a second install running alongside the first, and that second install needs its own identity. He chooses another install name for it and uses that name in each step and command for that install, in place of `mcp-tunnel`. He also works in a new directory so the first install's files stay intact. Later, the first install is removed using its own name and directory.